An unfamiliar plugin may turn up when a Claude Enterprise team lists its plugins, even though no publishing pipeline uploaded it. A possible explanation is that a member or an administrator added it in claude.ai, which both roles can do. Plugins added that way might be listed next to pipeline-published ones in the inventory of the Plugins API.